A student named Devon is writing his first Kotlin integration for Claude. He has crammed "send a state code, it must be text, don't leave it out" into one long sentence and wonders where such rules properly belong.

They belong in the tool's input schema. With the Model Context Protocol (MCP) Kotlin SDK, the `inputSchema` argument of `server.addTool` takes a `ToolSchema`. Its `properties` is a `buildJsonObject` block in which every parameter has a `putJsonObject` of its own, carrying a `type` such as `"string"` or `"number"` and a `description`. The names of mandatory parameters go in `required`.

```kotlin
ToolSchema(
    properties = buildJsonObject {
        putJsonObject("state") {
            put("type", "string")
            put("description", "Two-letter US state code (e.g. CA, NY)")
        }
    },
    required = listOf("state"),
)
```

For a tool taking coordinates, Devon would write two blocks, `latitude` and `longitude`, each with type `"number"`, and set `required = listOf("latitude", "longitude")`.